**Q: `BetaIPAllowlistAdminAccess`: what can it be?**

It is one of two types. The Claude API's beta IP Allowlist reference defines it as a union, meaning that a value takes exactly one of the listed forms:

```
BetaIPAllowlistAdminAccess = BetaIPAllowlistAdminAccessAnyAddress or BetaIPAllowlistAdminAccessListedAddressesOnly
```

The first variant is `BetaIPAllowlistAdminAccessAnyAddress`, and the second is `BetaIPAllowlistAdminAccessListedAddressesOnly`. Code that handles this type therefore needs two branches. Keep it apart from `BetaIPAllowlistEnforcement`, a separate two-variant type that belongs to the same beta IP Allowlist API and has its own pair of variants.